Before Claude Code runs any shell command on his build machine, Sam wants to see exactly what is about to execute. He has been scrolling back through the terminal afterwards to reconstruct it.

A `PreToolUse` hook fits, because it is a handler that Claude Code runs before a tool call. As a command hook it receives JSON on stdin, with common fields such as `session_id` and `cwd` plus three event-specific ones: `tool_name`, `tool_input` and `tool_use_id`. For a Bash command, an excerpt looks like this:

```json
{
  "hook_event_name": "PreToolUse",
  "tool_name": "Bash",
  "tool_input": {
    "command": "npm test",
    "description": "Run test suite",
    "timeout": 120000,
    "run_in_background": false
  },
  "tool_use_id": "toolu_01ABC123..."
}
```

Sam's script checks that `tool_name` is `"Bash"`, then writes `tool_input.command` and `tool_input.description` to a file. Since those fields are event-specific, a script reused for other events can't assume they exist.